**I'm new to this. Since the container holds Claude's running code, can `messages` on my follow-up be just the tool result?**

No. A programmatic tool calling continuation on the Claude API (code execution tool `code_execution_20260120` or later) sends the whole conversation: the original user request, the paused assistant turn, then your result. In Python:

```python
messages = [
    {"role": "user", "content": "Query customer purchase history from the last quarter and identify our top 5 customers by revenue"},
    {"role": "assistant", "content": [
        {"type": "text", "text": "I'll query the purchase history and analyze the results."},
        {"type": "server_tool_use", "id": "srvtoolu_abc123", "name": "code_execution", "input": {"code": "..."}},
        {"type": "tool_use", "id": "toolu_def456", "name": "query_database", "input": {"sql": "<sql>"},
         "caller": {"type": "code_execution_20260120", "tool_id": "srvtoolu_abc123"}},
    ]},
    {"role": "user", "content": [
        {"type": "tool_result", "tool_use_id": "toolu_def456", "content": "..."},
    ]},
]
```

Replay the assistant's `text`, `server_tool_use` and `tool_use` blocks, keeping `caller` with its `type` and `tool_id`. The `container` ID and original `tools` array accompany it.